**Q: Need a random trace ID header on every outgoing Claude request from PHP. Example of a middleware class?**

Implement the Anthropic PHP SDK's `Anthropic\Middleware` interface, change the request in `handle()`, and hand it to `$next`, the closure that forwards it:

```php
use Anthropic\Middleware;
use Psr\Http\Message\RequestInterface;
use Psr\Http\Message\ResponseInterface;

final class TracingMiddleware implements Middleware
{
    public function handle(RequestInterface $request, \Closure $next): ResponseInterface
    {
        return $next($request->withHeader('x-trace-id', bin2hex(random_bytes(8))));
    }
}

$client = new Client(requestOptions: ['middleware' => [new TracingMiddleware()]]);
```

The request and response types are the `Psr\Http\Message` interfaces. The last line registers an instance in the client's `middleware` request option, which takes an array.